**Filtering a batch message down to text blocks**

*One-liner for text only from a succeeded Claude batch message? C#.*

Use this LINQ chain on `ok`, the object filled in by `item.Result.TryPickSucceeded(out var ok)` in the Anthropic C# SDK:

```csharp
foreach (var text in ok.Message.Content.Select(b => b.Value).OfType<TextBlock>())
{
    Console.WriteLine(text.Text);
}
```

The message's `Content` is made up of content blocks. `Select(b => b.Value)` takes each block's `Value`, and `OfType<TextBlock>()` keeps only the values that are `TextBlock` instances. The string itself is in the `Text` property of each one. Both operators come from LINQ, so the file needs `System.Linq` imported.